A film festival's scheduling agent cancelled a screening before the program director had said yes, although that tool call was supposed to need approval. The team runs a self-hosted Claude Managed Agents server with a worker built on the official SDK. A worker is the process that executes the agent's tool calls, and this one was built on an earlier SDK version.

The SDK version explains the symptom. A worker on an earlier version executes each tool call the moment it arrives, including calls that need approval or that a policy denies. The latest version's worker holds a call that needs approval until approval comes, and it never executes a call that a policy denies.

The fix is to update to the latest version of the SDK and rebuild the worker on it.